# Key Terms for Agents and Data in Claude for Financial Services

These terms appear in customer and partner statements on Anthropic's Claude for financial services page.

**AML investigation agent.** AML stands for anti-money laundering. FIS, which says it sits at the center of how money moves for thousands of financial institutions worldwide, chose Anthropic as its provider when it began to build AI agents. The two companies are building an agent that, FIS says, compresses AML investigations from days to minutes. Agents for credit decisioning, fraud prevention and deposit retention are to follow, and FIS says its clients won't need to build this infrastructure themselves.

**Commercial Graph and D-U-N-S Number.** Dun & Bradstreet describes these as the global standard for business identity and relationships. In its account, bringing them into environments like Claude lets agents and other AI systems work on verifiable data and understand real-world connections, producing the "deterministic, auditable outcomes required in financial workflows." The company's own team members also use Claude in their workflows.

**Model Context Protocol (MCP) servers and Smart APIs.** Moody's names these as the two channels through which it delivers its GenAI-ready data. Through its partnership with Anthropic, Moody's says, ratings, research and public and private company information become accessible directly where customers are innovating.

**Semantic layer.** Moody's says this is the means by which it enriches its data.

**Multi-step workflow.** This is a task carried out as a sequence of steps. One customer said the notable thing about Claude Fable 5 was how little friction arose while it executed such workflows. The same customer said that, compared to other models, Claude Fable 5 showed an emergent ability to pull complex data and an efficiency not previously possible.